**Trading scalability against ease when linking Claude to support tickets**

A team that wants the simpler build for connecting Claude to its support ticket system has to accept unnecessary calls to that system; this option is the pull-based approach. If scalability matters more, the team must expose a public endpoint and weigh the security implications that come with it, which describes the push-based approach with webhooks. Both options and their costs appear in a reference answer from the evaluation set of the Claude Cookbook's RAG (retrieval augmented generation) guide, dated July 2, 2024.